**Leaving test-script calls to Claude out of a C# trace**

During development, a C# project might run throwaway Claude API calls next to the ones under study, and the extra SDK spans clutter the console. Editing the OpenTelemetry tracer provider is unnecessary. Give the throwaway calls a client of their own and disable spans on it. The Anthropic C# SDK does this per client, when the `OpenTelemetry` property of `AnthropicClient` is assigned `false`:

```csharp
AnthropicClient quietClient = new() { OpenTelemetry = false };
var message = await quietClient.Messages.Create(parameters);
```